Someone packaging the sandbox library into their own desktop application needs to know which file makes Java programs use the proxy, and what happens if their bundle leaves it out.

In Anthropic Sandbox Runtime (srt), that file is the Java proxy agent, shipped in the npm package as `vendor/java-proxy-agent/srt-proxy-agent.jar`. Its source is in `vendor/java-proxy-agent-src/`. The release workflow builds it, and it can also be built locally with JDK 17 or later:

```bash
npm run build:java-agent
```

If srt does not find the jar, it leaves `JAVA_TOOL_OPTIONS` alone and JVMs behave as before, ignoring the proxy environment variables. A bundler that keeps the jar somewhere else can point srt at its own copy with `javaAgentJarPath`.